Keep-alive is the term for a Claude API request sent during a pause to refresh the 5-minute prompt cache, as an alternative to the 1-hour cache duration. Anthropic's cost measurements from August and September 2026 sent these requests with `max_tokens: 1`. Their value varied by model. For Claude Sonnet 5 and Claude Opus 5, the 1-hour duration is the setting to use. On Claude Opus 5.5, keep-alives cost less than the 1-hour setting with 5% and 10% of turns paused, but more when a pause of 6 minutes or longer came before every turn.